**Counting the people who touched a plugin**

Someone who invokes a plugin on three days of a requested range is one user, and the Claude API counts that person once: over a range selected with `starting_date` and `ending_date`, the figure is an exact distinct count for the window, not daily numbers added up. Installing alone is enough to be counted, as is invoking. For a single `date`, the figure covers just that day. The field is `distinct_user_count`, returned by the beta Get Plugin Usage endpoint, `GET /v1/organizations/analytics/plugins`.